A sleeping laptop or a dropped network connection can interrupt a local Claude Code session that you are following from your phone or browser. When the machine comes back online, Claude Code restores the connection by itself, apart from some cases that fall under the feature's stated limitations. This automatic reconnection belongs to Remote Control, the Claude Code feature that links claude.ai/code and the Claude app for iOS and Android to a session running on your own computer.